After a long session building a wedding-venue brochure deck, an event planner asks why Claude should look at pictures of slides whose code it wrote itself. The pptx skill in Anthropic's anthropics/skills GitHub repository gives the reason: after staring at the generating code, one tends to see what one expects rather than what rendered.

Its required visual QA means converting the slides to images and inspecting every one fresh. A subagent, a separate helper agent, works well for this if one is available. The first thing to check is text overflow or text cut off at a box or slide boundary, which the skill calls the most common defect and always user-visible.

One caveat applies if the planner chose a font that the previewer renders unreliably, such as Georgia. The preview is then approximate, so Claude should trust the ~10% slack left in the container, not the apparent fit.